**Does a quiet Claude Code background session keep its process?**

A Claude Code background session with a pending `/loop` wakeup or another session-scoped scheduled task counts as working. So does one with a subagent, workflow, monitor or MCP task still running. Working sessions keep their processes, as do attached sessions and sessions paused on a permission prompt or other dialog. These rules are applied by the supervisor, the background service that runs the sessions shown in agent view, a research preview feature.